In Enterprise Frontier Safeguards (EFS) on Claude Platform, `anthropic-user-profile-id` is the header that attributes a Claude API request to one of a platform's customers. Its value is the ID of the user profile that the platform keeps for that onboarded customer, and the platform adds it to every request it makes for them. One category of traffic goes without it: requests for the platform's own use include no user profile ID and are sent through the platform's internal organization.